Songs in a choir's lyric-sheet app keep getting new lines one row too high. Claude asks to add a refrain at line 4, and the developer's handler places it above that line. The handler also has no idea what to do when the line number is zero.

This is the `insert` command of the Claude API text editor tool (`text_editor_20250728`), which the application executes locally. It takes `path`, `insert_line` and `insert_text`, and the text goes after the line numbered `insert_line`. For this `tool_use.input`, the refrain follows line 4:

```json
{
  "command": "insert",
  "path": "songs/river.txt",
  "insert_line": 4,
  "insert_text": "Refrain: Row on, row on\n"
}
```

An `insert_line` of `0` means the beginning of the file, so a title sent with `0` lands before the existing first line. As with every editor command, the handler first verifies that `path` stays within the project root.